**An Enter key that went to the wrong place at a stables**

A riding stables' assistant reads lesson sign-ups from a booking website and copies them into a desktop horse rota. The developer routes Claude's calls by action name alone, and a key press meant for the web page lands in the rota.

Declaring the browser use tool, which fits tasks that stay inside webpages, in the same request as the computer use tool (`computer_toolset_20260801`) is supported. The two toolsets operate independently, though, and some member names, including `key` and `screenshot`, exist in both. The `toolset_name` value on each `tool_use` block says which toolset is meant, and desktop actions carry `"toolset_name": "computer"`. Route on that value plus `name`.

Each toolset also has its own coordinate frame, so a position from a browser call shouldn't be reused on the desktop display.